`api/config`, `api/bot/token` and `api/channel/list`, the three endpoints under `/team-chat/` probed with curl in the Zoom plugin's Team Chat runbook, each have an expected healthy response. `api/config` shows the required flags as configured. `api/bot/token` returns JSON, either a 200 or an actionable 4xx, and never an HTML 404 page. `api/channel/list` returns validation errors or data rather than a generic 404.